`chat_migration:write:admin` is the Zoom classic OAuth scope (an app permission with associated APIs) described as "Migrate chat history from another vendor". Its five APIs are Migrate a chat channel, Migrate channel members, Migrate chat messages, Migrate chat message reactions and Migrate 1:1 conversation or channel operations. Its companion `chat_migration:read:admin`, "View information about a chat history migration", has two: Get migrated Zoom user IDs and Get migrated Zoom channel IDs. Both entries are in `classic-scopes.md`, part of the Zoom plugin in anthropics/knowledge-work-plugins.